**No attestation found for a customer who handled their own EFS application**

*One client sent their Enterprise Frontier Safeguards application to Anthropic themselves. I found no eligibility mark on their user profile and no status. Did we skip a step, and should I mark them now?*

A missing mark is normal here: a customer who applies to Anthropic directly for Enterprise Frontier Safeguards (EFS) has no mark. Their status, `programs.efs` on the user profile, can also be empty until Anthropic approves them.

Only one diagnostic step applies to this customer. Retrieve the individual user profile again without any beta whose name starts with `user-profiles-`, since some of those betas leave out `programs`. The steps about finding or adding a mark don't apply. If the status is still empty, ask the customer where their application stands.